Fatima edits product copy for an online shop. Her Claude Code mod checks short blurbs against a long style guide, and each check sends the whole guide again at the full input price, followed by two new sentences.

The mods API method `$.model.complete` supports the Claude API's prompt caching, which fits this pattern. The API caches the start of a request, called the prefix, up to a cache breakpoint that the mod sets. When every call begins with the same long static content, such as instructions or reference material, the breakpoint belongs at the end of that content.

Fatima puts the style guide first, marks its block with `cache: true` (arrays of blocks need Claude Code v2.1.292 or later), and places each blurb after it. Later calls then read the guide from the cache instead of paying the full input price for it.